**Letting a user pick a file for an MCP server**

For a host to open a native file picker and hand the selected file's content to a Model Context Protocol (MCP) server, it first has to learn that a file is wanted. That signal would come from a declaration made by the tool or by the elicitation request. Defining how those declarations are made is the reason the MCP File Uploads Working Group was chartered.